At month end, a finance manager asks how much the company spent on Claude in Excel and PowerPoint. The administrator, Marek, goes looking for a report in Claude's admin console, forgetting that the firm routes its requests through Microsoft Foundry.

Claude for M365's usage analytics and spend tracking apply when users sign in directly with their Claude accounts. In that setup, the Claude Enterprise Analytics API provides usage aggregates, and the usage analytics dashboard in the admin console offers CSV exports of Team and Enterprise plan usage.

When the add-ins connect through a third-party platform such as Amazon Bedrock, Google Cloud Vertex AI, Microsoft Foundry, or an LLM gateway, usage and spend are tracked elsewhere: in the cloud provider's billing console and the gateway's logging. Marek should pull the figures from his cloud provider's billing console, plus gateway logs if the firm uses a gateway.